**Q: Am I right that the claude-quickstarts `openshell-policy/` unit tests run without an Anthropic API key or an OpenShell install?**

Yes, they need neither API access nor OpenShell. From `managed-agents/self-hosted-sandboxes/openshell-policy/`, run:

```
make dev && make test
```

This builds a virtual environment holding `agentpolicy`, the demo's policy tool, together with the generated gRPC client, and then runs the unit tests. The tests still exercise real code: they execute `../openshell/on-work.sh`, the script that handles each claimed session, against a stub `openshell` command. One extra file, `tests/test_real_prover.py`, joins the run when `openshell-prover` is on your PATH.